**When a claude-for-manufacturing geometry estimate only reports failure**

Some geometry estimates in the claude-for-manufacturing plugin have a single job, which is to say that the design step failed. A geometry estimate normally passes the part's stock, features and operations from `rfq-to-quote` to `quote-build`, but one whose Fusion document picked up unrequested geometry is never put out as usable. The contract words it as "The step failed; the estimate exists only to say so." This state is the one where `document_integrity.result` reads `foreign_geometry`.